Every few months a graduate student signs up for a free week of some service, forgets about it, and gets charged. Rocket Money described a planned answer in its Q&A with Anthropic. Rowan, the company's text-message financial assistant built on Claude, already takes plain-language requests such as "How much did I spend on this?", "Can you negotiate this bill?" and "Can you cancel this subscription?", and then does the work. Aaron Dignan, VP of Product & AI, said the company was about to roll out free-trial tracking. With that feature, Rowan reads the user's Gmail, notices that a trial has started, and sends a text the day before it renews, which leaves the student time to decide whether to keep the service. At the time of the interview the feature had not yet launched.